After a radio station's playlist assistant gets a revised set of show notes, its developer tries to explain two charges. The prompt is split into marked chunks, four kept for an hour and the last for five minutes.

Mixed-lifetime prompt caching on the Claude API bills by where the `cache_control` breakpoints hit or miss. In the first request the order is 1h hit, 1h miss, 1h miss, 1h miss, 5m miss. Tokens up to the first breakpoint are cache reads. Tokens from there to the last 1-hour breakpoint are 1-hour writes, with the two misses in between falling inside that span. Tokens from that point to the 5-minute breakpoint are 5-minute writes.

In the second request every breakpoint misses. Position `A`, the token count at the last cache hit, is zero, so the cached prefix is billed only as 1-hour writes followed by 5-minute writes.